Every test passed after Yuki joined two agents in a parcel tracking assistant, and she is ready to call it done. A colleague asks whether the right answers came for the right reasons.

The merge step of Anthropic's single-agent-loop-kit says to check exactly that by reading the chain tasks. For every task that runs both agents of the pair, open the trace even if the task passed. Then confirm that what the first half found, such as the id or the date, was actually used by the second half. In Yuki's case, she looks at whether the tracking lookup used the id that the order lookup had just found. The kit gives the reason in one line: "A merge that passes by luck shows up here."